**Checking tier, speed mode and server tool counts**

After a call to the Claude API's beta Messages endpoint (`POST /v1/messages`), the response can confirm three details of processing. Whether the priority, standard or batch tier applied is reported in `usage.service_tier`. Whether inference ran in `"fast"` or `"standard"` mode is reported in `usage.speed`. The count of server tool requests is in `usage.server_tool_use`. Any of the three may be null. Note that `"standard"` is a valid value for both the tier and the speed mode, which are separate fields.